**The `.agents/skills/` convention**

`.agents/skills/` is a widely adopted convention for sharing Agent Skills across clients. When a client scans these paths, skills installed by other compliant clients become visible to it automatically, and the same holds in the other direction. The location is a convention rather than a requirement. The Agent Skills specification defines only what goes inside a skill directory and does not mandate where such directories live.